**I write Agent Skills on Windows. Backslashes in paths are fine, right?**

No. File paths in an Agent Skill (a `SKILL.md` instruction file for Claude plus any bundled scripts and references) should always use forward slashes, and that holds even when you author on Windows.

| Use | Avoid |
|---|---|
| `scripts/helper.py` | `scripts\helper.py` |
| `reference/guide.md` | `reference\guide.md` |

Portability is the reason. Unix-style paths with forward slashes work across all platforms, while Windows-style paths with backslashes cause errors on Unix systems. Choosing forward slashes costs you nothing on your own machine and keeps the Skill from breaking on a Unix system, so replace any backslash separators you find in your Skill's paths.